**My plugin has nested folders for its skills. How do I keep that structure when I upload a new version through the Claude API? Can I just zip it?**

Both approaches work with Create Plugin Version (`POST /v1/organizations/plugins/{plugin_id}/versions`), the Plugins API endpoint for Claude Enterprise organizations.

The first is a single archive: send one `files[]` part containing a `.zip` or `.plugin` file that holds everything.

The second is one `files[]` part per file. Here the part's filename carries the structure, so set it to the file's path within the Plugin. This cURL flag takes a local `SKILL.md` and places it at `skills/review-pr/SKILL.md`:

```bash
-F 'files[]=@SKILL.md;filename=skills/review-pr/SKILL.md'
```

Whichever you choose, the upload has to include the manifest, `.claude-plugin/plugin.json`.